An idle status event from a Claude Managed Agents session (beta) doesn't mean that every file in `/mnt/session/outputs/` is listed yet. A delay of a few seconds is possible. A C# client that leaves its event loop on `BetaManagedAgentsSessionStatusIdleEvent` and looks for outputs immediately may therefore not see one that it expects. The remedy is a retry: call `client.Beta.Files.List` again with `ScopeID = session.ID` and `Betas = ["managed-agents-2026-04-01"]`, then check the results from `Paginate()` once more.